**Do all three entries need a `name` when I declare computer, bash and text editor tools together?**

Only two of them have one. In a Claude Messages API request, the computer use toolset entry consists of a `type` alone. The bash tool and the text editor tool each carry a `type` and a `name`. These are the two tools that a computer use model such as `claude-opus-5-6` typically uses alongside the desktop. In Python the array looks like this:

```python
tools=[
    {"type": "computer_toolset_20260801"},
    {"type": "bash_20250124", "name": "bash"},
    {"type": "text_editor_20250728", "name": "str_replace_based_edit_tool"},
]
```

That one nameless toolset entry gives Claude 17 member tools, among them `screenshot`, `left_click`, `type` and `zoom`. The member names show up later, in the `name` field of the `tool_use` blocks that Claude returns.